Code that builds a web filter from stored data for Claude Managed Agents has three cases to handle. If it collects more than 64 domains, or a domain longer than 255 characters, the list is over the limit. If the same domain shows up twice, the duplicate causes a rejection. If it collects nothing, it must not send an empty array, because "no restriction" is expressed by `null` or by dropping the field. These rules govern `allowed_domains` and `blocked_domains` on the `web_search` and `web_fetch` entries of `agent_toolset_20260401`.